A developer is setting up an automated finance job that runs in an agent session. The result has to be an Excel file, but no copy of Excel or any other Office program will be open while the job runs.

`xlsx-author`, one of the components of the Statement Auditor plugin in the Claude marketplace, is meant for this case. It produces a .xlsx file on disk instead of driving a live Excel workbook. The listing calls this headless, meaning the file is written with no application window to control, and says the component is "for managed-agent sessions with no open Office app."

For the developer, the output is a saved .xlsx file on disk. Statement Auditor, the plugin that carries it, audits pre-generated LP (limited partner) statements before distribution.